Disconnecting an app from Claude stops Claude from using that app. It doesn't unlink the app, meaning end the ongoing access to Claude account details granted through Sign in with Claude (beta), and it doesn't delete the user's account with the app. What deleting that account does depends on the app, so its team is the contact, and the Claude account isn't affected. Logging out is separate too: leaving Claude doesn't log the user out of the app, which has to be done in the app.